Stat tiles for the headline growth numbers, a panel of customer sentiment themes with verbatim quotes, a dated list of competitor changes marked observed or inferred, and a final panel of three actions make up a single house-style HTML page. This visual artifact is the default format of marketing-monday, the weekly growth briefing skill in Anthropic's Small Business plugin. It comes on top of the summary in chat and does not replace it.